No SDK covers `auth.claude.com`, so finishing a customer's link in Linked billing (beta) means making an HTTP call yourself, and promptly: the callback's code lasts 5 minutes. Build a JSON body with `grant_type` set to `"authorization_code"`, the `code`, your PKCE `code_verifier`, the `redirect_uri` from the pushed authorization request that started the approval, and your `client_id`. Add a `client_assertion`, with `client_assertion_type` set to `"urn:ietf:params:oauth:client-assertion-type:jwt-bearer"`. POST it to `https://auth.claude.com/v1/oauth/token`. This call is the code exchange.